**Worked example: moving a Claude-on-Bedrock helper from Node.js to Deno**

A developer has a small JavaScript helper that calls Claude with the Anthropic SDK for AWS Bedrock, `@anthropic-ai/bedrock-sdk`, on Node.js, and wants to run it on Deno.

She begins with the library's supported runtimes. Deno qualifies from v1.28.0 upward. The rest of the list consists of non-EOL Node.js releases (those not past end of life) from 18 LTS onward, Bun 1.0 or later, Cloudflare Workers, Vercel Edge Runtime, Nitro v2.6 or greater, and Jest 28 or greater in its `"node"` environment. Her Deno version meets the minimum.

Next comes the import. Under Node.js the file began with `import { AnthropicBedrock } from '@anthropic-ai/bedrock-sdk';`. On Deno the module name takes the `npm:` prefix, forming an npm specifier:

```js
import { AnthropicBedrock } from "npm:@anthropic-ai/bedrock-sdk";
```

Her helper receives an `AnthropicBedrock` instance as `client` and sends one message through `client.messages.create`:

```js
async function greet(client) {
  const message = await client.messages.create({
    model: 'global.anthropic.claude-sonnet-5-6',
    messages: [{ role: 'user', content: 'Hello!' }],
    max_tokens: 1024,
  });
  console.log(message);
}
```

The request names the model `global.anthropic.claude-sonnet-5-6`, supplies a single `user` message, and sets `max_tokens` to 1024.

When she later wants to go beyond this greeting, she turns to the README of the main Anthropic TypeScript SDK, `@anthropic-ai/sdk`. The Bedrock library extends that SDK, so the main README gives the more detailed usage guidance.